Marcus maintains an open-source charting library and has a careful checklist for reviewing pull requests (PRs), the proposed code changes that contributors send in. He pastes it into Claude Code by hand before each review. He wonders whether to make it permanent by adding it to the instructions that load every time.

In Claude Code, a PR review checklist fits a skill rather than CLAUDE.md. The CLAUDE.md file loads into every conversation, so the checklist would be in context even while Marcus writes new code, when it isn't needed. A skill is task-specific expertise that loads on demand: its instructions join the conversation when Claude matches a request to it.

With the checklist written as a skill, it activates when Marcus asks for a review. During ordinary feature work it stays out of context, and the manual pasting is no longer necessary.